**Finding out which regions a Cloud Storage bucket may use**

Two questions come up when placing a Google Cloud Storage bucket for the Enterprise Frontier Safeguards beta: what does the location decide, and which locations are permitted? The location decides where your cloud provider stores the objects in the bucket. It has no influence on where model inference runs or where Anthropic processes your data. For the permitted locations, open the Claude Console's **Connect storage** dialog and read its **Google Cloud region** list.